# How to restore the version of a git-sourced Claude Code plugin

Claude Code uses a commit as the version of a git-sourced plugin. If `claude plugin list` prints `Version: unknown`, one possible reason is that Claude Code couldn't read that commit. This can affect a plugin with its own repository and equally a plugin that lives inside a git-hosted marketplace (a marketplace is a catalog Claude Code installs plugins from).

Run the steps below in your shell. Substitute your plugin's `name@marketplace` line from `claude plugin list` for `formatter@my-marketplace`.

1. Bring Claude Code to v2.1.302 or later. Those versions clone in a format from which the commit can be read.

   ```shell
   claude update
   ```

2. Refresh Claude Code's copy of the marketplace. For plugins inside the marketplace repository, that copy is what holds the commit.

   ```shell
   claude plugin marketplace update my-marketplace
   ```

3. Update the plugin, which rewrites its recorded version.

   ```shell
   claude plugin update formatter@my-marketplace
   ```

4. List plugins and read the `Version:` line. Expect a value such as a 12-character commit ID.

   ```shell
   claude plugin list
   ```

## If one block still says `unknown`

One run of `claude plugin update` touches one scope's block, so another block can remain unchanged after step 3. Find the `Scope:` value in the block that is still `unknown` and pass it explicitly:

```shell
claude plugin update formatter@my-marketplace --scope project
```

For project and local scope, the working directory matters. Run the command from the folder of each project that uses the plugin.